**How do I check an MCP OAuth credential I stored in a vault, and can a read-only account do it? Claude Models on Google Cloud (Anthropic managed).**

Call the validation route for that credential:

```
POST /v1/vaults/{vault_id}/credentials/{credential_id}/mcp_oauth_validate
```

A read-only account can't make this call. The route has its own Google Cloud IAM permission, `vaults.verify`, distinct from `vaults.get` (reading a credential) and `vaults.update` (creating, changing or deleting one). `roles/claude.user` and `roles/claude.admin` include `vaults.verify`. `roles/claude.viewer` carries only `get` and `list` permissions, so a Viewer can read the credential but receives an HTTP 403 error from Google Cloud when attempting the check.